**No end date for `claude-mythos-preview`, so is it still Active?**

*I can't find a shutdown day for `claude-mythos-preview` anywhere. I take that to mean it's fully supported.*

That reading is wrong. Anthropic deprecated `claude-mythos-preview` on June 9, 2026, and its retirement date is still to be announced. A missing date doesn't change the status: as a Deprecated model it still functions, but it is no longer recommended and is likely to be less reliable than an active model. Since usage of a deprecated model has to move before retirement, you can start testing an active model now instead of waiting for the date. Anthropic announces retirements in advance at platform.claude.com/docs/en/about-claude/model-deprecations, so check there for the date on Anthropic-operated platforms such as the Claude API.